**`ant` 2.18.0 and false edit detection on deployments**

Version 2.18.0 of the Anthropic CLI (`ant`) is the release to move to when `ant apply` refuses a Managed Agents deployment that nobody edited. Some versions before it interpret the `async_tools` field in the deployment's API response as a modification. Updating to 2.18.0 or later removes that misreading.

```sh
ant --version
curl -fsSL https://platform.claude.com/install/ant.sh | sh   # run again to upgrade
```